A finance director at a publishing house asks her systems manager a blunt question: why should the company go through the trouble of changing how staff use Claude, when people have settled into using chat and Cowork separately?

The manager can relay Anthropic's own case, set out for its webinar "Unified Claude: Security and admins Q&A session". Anthropic's position is that one unified Claude is simpler for a team, makes it easier for end users to use Claude for work, and is easier for admins to govern. These are Anthropic's claims, and the on-demand session is where its team explains the reasoning behind them. The manager can add a practical point from the same page: the separate chat and Cowork experience is to be deprecated, so the move to unified Claude is meant to happen before then.